**Comparison: organisation tools and individual tools in the InfoTrack plugin for Claude**

The InfoTrack plugin for Claude carries out real-time searches of official government and regulated registries, and company records, property titles, bankruptcy checks and security interests are among the things it covers. Eight of its tools share the prefix `asic_mcp__`. Five of them name organisations and three name individuals. The table sorts them by the verb that follows the prefix.

| Verb | Organisation tools | Individual tools |
|---|---|---|
| lookup | `asic_mcp__lookup_organisation_name`, `asic_mcp__lookup_organisation_number` | none |
| order | `asic_mcp__order_organisation_extract`, `asic_mcp__order_organisation_relational_extract` | `asic_mcp__order_individual_lookup`, `asic_mcp__order_individual_extract` |
| fetch | `asic_mcp__fetch_organisation_extract_order` | `asic_mcp__fetch_individual_extract_order` |

**Where the two sides match.** Each has a tool named for ordering an extract and a tool named for fetching an extract order. The fetch names differ by a single word, `organisation` in one and `individual` in the other, and the same holds for the two plain extract orders.

**Where they differ.** Organisations have two tools that start with `lookup`, one ending in `name` and the other in `number`. Individuals have no tool that starts with that verb. Their lookup appears under the order verb instead, as `asic_mcp__order_individual_lookup`. A relational extract is listed for organisations alone, as `asic_mcp__order_organisation_relational_extract`, and it has no counterpart among the individual tools.

Every one of the five organisation identifiers spells the word with an "s," as `organisation`.